Before launch, the maker of a ski-rental chatbot copied shop records from a prototype that ran under a different Claude organization. Now every call meant to charge a rental shop comes back as a 400, even though each one carries an ID for the shop.

The app uses linked billing, the Claude Platform beta in which a customer's Claude organization is tied to one of your user profiles and pays for requests. The Claude API checks the value in the `anthropic-user-profile-id` header in two ways: it must be well formed, and it must be one of your own organization's user profiles. An ID that fails either check gets a `400 invalid_request_error` with no error code.

IDs left over from the prototype's organization fail the second check. The fix is to send each shop's user profile ID from the organization that now makes the requests.